**Where does the token count show up when I call Voyage AI embeddings over HTTP? I'd like to log it next to each batch.**

Read `usage.total_tokens`. The Atlas Embedding and Reranking API's `/v1/embeddings` endpoint returns a JSON object shaped like this for two inputs:

```json
{
  "object": "list",
  "data": [
    {
      "object": "embedding",
      "embedding": [-0.013131560757756233, 0.019828535616397858 /* ... */],
      "index": 0
    },
    {
      "object": "embedding",
      "embedding": [-0.0069352793507277966, 0.020878976210951805 /* ... */],
      "index": 1
    }
  ],
  "model": "voyage-4",
  "usage": {
    "total_tokens": 10
  }
}
```

At the top level, `object` is `"list"`, `model` names the model, and `usage` carries the token total for the request. The vectors sit in the `data` array, where every item has `"object": "embedding"`, an `embedding` array of floats, and an `index`. In this example, both inputs together used 10 tokens.